**Four questions from a nonprofit director's week**

Abena runs a food bank. This week she has to understand the volunteer onboarding steps, make sense of a donations spreadsheet, pick between two warehouse leases and explain the distribution network to her board.

Claude's custom visuals, which Claude builds inline in its responses, can suit each job. Claude might generate:

- A flowchart when she asks, "Show me how this process works."
- An interactive chart when she uploads the donations as a CSV file and asks, "What does the data show?"
- A side-by-side comparison when she asks for help deciding between the two leases.
- A diagram alongside its explanation when she asks it to visualize the distribution system.

Custom visuals are in beta for all Claude users on web and desktop, in chat and Cowork. Claude may not always produce a visual when she expects one.